**Q: What's the cheapest way to check whether a builder method exists in the Claude Java SDK? I don't want to lose ten minutes on it.**

Ask the jar. Two shell commands locate names in the Anthropic Java SDK quickly:

```
jar tf <anthropic-java-core jar> | grep -i <term>
javap -classpath <jar> com.anthropic.models....
```

The first searches the jar's listing for your term, and the second inspects a class you name. Then write your code with what you found and compile it; a `cannot find symbol` error points at any member you got wrong.

Skip the idea of compiling and running a separate reflection program to enumerate members. Its first build is slow enough that many environments push it into the background, which leaves you stuck in a polling loop.